Rates fall for one team and climb for another, yet both must edit their Messages API requests in the same places. The team leaving `claude-opus-5` pays less per token, and the team leaving `claude-sonnet-5` pays more for input and for output. Each loses the ability to switch thinking off and the ability to force a tool call, and each finds a lower default effort level. The model both are moving to is Claude Opus 5.6, `claude-opus-5-6`.